**Quick check on the Anthropic Python SDK: if I add timing to one request, do I lose my logging for that request? And does timing stick around afterward?**

No to both. Suppose `logging_middleware` and `timing_middleware` are two middleware functions, meaning functions that run around each request, one printing and one measuring duration:

```python
client = Anthropic(middleware=[logging_middleware])

message = client.with_middleware(timing_middleware).messages.create(
    model="claude-opus-5-6",
    max_tokens=1024,
    messages=[{"role": "user", "content": "Hello, Claude"}],
)
```

That `messages.create` call is both logged and timed, with the client's logging middleware first and the added timing middleware last. Any other request made on `client` goes through the logging middleware only, because `with_middleware()` returns a copy and leaves `client` as it was. The copy shares the original's HTTP client, so don't close it.